**Decision guide: is the Netflix and Claude Sonnet 4.5 webinar relevant to your question?**

"Scaling AI Agent Development at Netflix: Production Insights with Claude Sonnet 4.5" is a technical session available on demand on claude.com. Anthropic's Applied AI team and Netflix engineering leaders present it, and it addresses how Netflix scales AI-powered productivity for over 3,000 developers. The questions below match the four topics that the webinar announces.

- **How does a large engineering organization choose and grow its internal AI capabilities?** The infrastructure strategy topic covers how Netflix prioritizes and scales those capabilities across a 3,000+ developer organization.
- **How can results be measured?** The evaluation topic covers the frameworks Netflix uses to measure model performance and developer productivity and to drive continuous improvement.
- **What does the model contribute?** A topic on Claude Sonnet 4.5 capabilities covers the features that, in Anthropic's description, enable reliability and performance.
- **What comes after operational assistant bots?** The developer experience topic is about transforming that experience by moving beyond such bots.

Two further points help in deciding. Viewers who want concrete material should know that Anthropic describes the session as going beyond theory to show real implementations, architectural decisions and demonstrated productivity improvements at Netflix. Viewers interested in a particular model version should note that the Netflix work shown is described as powered by Claude Sonnet 4.5, the model named in the title.